A co-owner of a small events company already knows that Claude can list accounts and record transactions in Orla. He asks what else the connection offers, since he cares about the company's overall worth, who owes whom among the partners, and warnings about vendors.

Beyond its listing and writing tools, the Orla connector for Claude includes three more tools:

```
orla_net_worth
orla_split_balances
orla_whoami
```

It also has five risk tools:

```
orla_risk_alerts
orla_risk_case
orla_risk_check
orla_risk_counterparties
orla_risk_trace
```

These eight are part of the connector's 18 tools. Orla says the connector reads what a space is worth right now and who owes whom on shared expenses. For his vendor question, one condition matters: open fraud findings on the people a user pays are readable only for business spaces with counterparty monitoring, and fraud verdicts are not offered through the connector.